`betaZodTool()` and `betaTool()` are the two helpers in the Anthropic TypeScript SDK for defining type-safe tools for the tool runner, the beta feature that runs tools when Claude calls them. The first uses Zod validation, is the recommended approach, and requires Zod 3.25.0 or higher. The second defines tools with JSON Schema and works without Zod, but it does not validate Claude's input at runtime.

```typescript
import { betaZodTool } from "@anthropic-ai/sdk/helpers/beta/zod";
import { betaTool } from "@anthropic-ai/sdk/helpers/beta/json-schema";
```